Narrowing a list of US doctors to those that fit an insurance carrier or plan takes one extra, optional detail from the user. The search itself starts with two things: a description of the kind of doctor or the medical issue, and a location supplied as a ZIP code or as a city with its state. That is how a person runs a search in Vital Care Finder, a plugin for Claude.